**Q: Java shop here. Our backend uses Spring Security's OAuth 2.0 login, and it's expecting RS256 on the ID token from Claude sign-in. Must we ask for different tokens?**

No, you can adjust Spring Security instead. Configure a resolver that returns ES256 as the expected algorithm for the ID token. ES256 is the algorithm Anthropic uses for Sign in with Claude (a beta feature) unless your app has been switched to RS256 in the Claude Console. Spring's Advanced Configuration page for OAuth 2.0 login is the reference for setting up the resolver: https://docs.spring.io/spring-security/reference/servlet/oauth2/login/advanced.html. The resolver affects only what Spring Security accepts, and Anthropic keeps signing your tokens the same way.